**Where a pinned proxy goes on Windows**

Per-user policy for Claude Desktop on 3P is disregarded whenever machine policy exists on a Windows PC, so the location of a pinned proxy matters. The machine location is `HKLM\SOFTWARE\Policies\Claude`. The user location, `HKCU\SOFTWARE\Policies\Claude`, is the right place only when your other Claude registry policy is already there. In either location, on Claude Desktop 1.44121.1 or later, the proxy address (for example `http://proxy.example.com:8080`) goes in a value of type `REG_SZ` named `egressProxyUrl`.